Swapping "concise" for "brief" in the prompt of a Claude-powered furniture-assembly helper moved the eval score up two points. Swapping it back moved the score up again. The developer has burned a day on edits he cannot tell from chance.

The example approach in the eval hill-climbing workflow for Claude apps (`/claude-api hillclimb`) spends rounds only on changes big enough to show above the eval's noise floor, the variation that appears between runs anyway. A new rule or a rewritten section qualifies, and a reworded line does not.

Each example round follows the same sequence. A fresh analyzer reads the train traces, which are transcripts from the training cases, and proposes one change. The change is applied, the full set of cases is rerun, and a status table is posted. The example runs 8 rounds at most; the actual number of rounds is the user's call.